The driver method `tool_result` (`toolResult` in TypeScript) is what answers Claude's browser calls when an application skips the SDK tool runner. It belongs to the beta browser toolset in the Anthropic Python and TypeScript SDKs, where a driver is your subclass of `BetaAbstractBrowserToolset20260801` and a member is one browser action, such as `navigate`. You put the driver in `tools`, read the member calls out of Claude's response, and hand each call to the method.

```python
result = browser.tool_result(call)
```

Calls that follow a failed call in the same turn are the exception: they're answered without being run.